**Q: Zoom's role endpoints only come with admin scopes, right?**

No. The granular OAuth scopes reference in the Zoom plugin for Claude (part of Anthropic's `knowledge-work-plugins` repository) lists every Zoom Account Roles endpoint with three scope variants: one with no suffix, one ending in `:admin` and one ending in `:master`. List roles shows the pattern:

```
role:read:list_roles
role:read:list_roles:admin
role:read:list_roles:master
```

All eight Roles endpoints follow the same shape, whether they manage roles themselves or role membership. In the plugin's table, each endpoint takes two rows: the unsuffixed and `:admin` scopes share one row, and the `:master` scope has a row of its own.